**Q: I found SEP-2127 on MCP Server Cards. Since it's marked Final, can I implement straight from it?**

Final means that the design was accepted, not that the text stays current. SEP-2127, titled "MCP Server Cards - HTTP Server Discovery", is an Extensions Track proposal for the Model Context Protocol (MCP), created on 2026-01-21. Having reached Final status, it is preserved as a historical record of the design as it was accepted. Changes made to the protocol after finalization are not reflected in it. For authoritative requirements, check the current MCP specification and its changelog. SEP-2127 remains useful for understanding why Server Cards, the metadata documents that describe MCP servers before a client connects, were proposed.